**What happens if I don't say where a file should go when I attach it to an agent session? Does it keep its filename as the path?**

The path is built from the file ID. In Claude Managed Agents (beta), the `mount_path` field that chooses a location is optional, and when you omit it the file is placed at `/mnt/session/uploads/<file_id>`.

This Python SDK call adds a file to an existing session with no path given:

```python
resource = client.beta.sessions.resources.add(
    session.id,
    type="file",
    file_id=file.id,
)
```

Here `file` is an earlier Files API upload. If you leave the path out, make sure the upload has a descriptive name so the agent can identify it. For a location that you pick yourself, supply `mount_path`: a value of `/data.csv` gives `/mnt/session/uploads/data.csv`.